The file skills/internal-comms/examples/company-newsletter.md is the company newsletter guide of the internal-comms skill in Anthropic's anthropics/skills GitHub repository. Skills are folders of instructions, scripts and resources that Claude loads dynamically for specialized tasks. This particular guide instructs Claude on writing a company-wide newsletter update, one that sums up the past week or month at a company and is meant to be read by everyone who works there.